Which handler should receive which event? Dmitri is structuring a Python relay for a board-game rules assistant, with one class tracking the reply as a whole and another rendering its parts, and he needs a routing rule.

The names of the Claude API's six stream event types give him one. Three begin with `message_` and describe the whole message: `message_start` holds metadata, `message_delta` holds `stop_reason` and usage, and `message_stop` marks completion. Three begin with `content_block_` and describe an individual block, such as a text or `tool_use` block: `content_block_start`, `content_block_delta` and `content_block_stop`.

```python
for event in client.messages.create(
    model="claude-opus-5-6",
    max_tokens=64000,
    messages=[{"role": "user", "content": "Explain castling"}],
    stream=True,
):
    if event.type.startswith("message_"):
        print("whole message:", event.type)
    elif event.type.startswith("content_block_"):
        print("one block:", event.type)
```

The prefix alone tells his relay which of the two classes an event belongs to.